**Q: Got `too_many_connectors`. Worth dropping `enabled` and trying again?**

Read the error message, because it tells you. When the Claude API's List Connectors endpoint (`GET /v1/organizations/connectors`) returns `too_many_connectors` with HTTP 400, the message says whether listing without the `enabled` filter will help.

The code covers two situations. The organization may have more connectors than the endpoint can list, or, when the `enabled` filter is used, more connector tool restrictions than it can filter by. Repeating the identical request helps in neither case. If the message says an unfiltered listing will work, each returned connector still carries its own `enabled` boolean, the owner's on/off switch.

The endpoint belongs to the beta Connectors API, which is available only to Claude Enterprise organizations without HIPAA readiness enabled.